"Retrieval Augmented Generation", abbreviated RAG, names one part of the Claude Academy course "Claude with Amazon Bedrock". An introductory lesson leads into text chunking strategies and text embeddings. Two lessons then treat the full RAG flow and how to implement it. The later lessons are on BM25 lexical search, a multi-search RAG pipeline, reranking results and contextual retrieval, and a quiz follows them.